After an update, a machine-learning contractor who uses Claude Desktop with Vertex is asked to approve a Google Cloud project value. A coworker on a company-managed laptop saw nothing.

Claude Desktop v1.40609.0 (2026-08-27) changed `inferenceVertexProjectId` and `inferenceVertexWorkforceUserProject`. When a value arrives from a bootstrap URL (an address that delivers configuration) that the user set up themselves, in Settings or a local configuration file, the user must approve it before it takes effect. Declining quits the app. Because the project ID is required, each such Vertex install prompts once after updating, so he should check the value and approve it.

Values never prompt when delivered through device management, or by a bootstrap URL that device management set or that `trustBootstrapDelivery: true` covers. Both keys must also match the Google Cloud project format.